**The 256 KiB limit and bundled code**

Every plugin file that isn't an image or font must stay under 256 KiB, or the Claude plugin directory holds the plugin for a reviewer. That rule matters to authors who want to get rid of a launcher or install finding by placing a package's code directly in the plugin folder. The finding does stop applying, but validation and the scan treat the new file the same as all the others, so a hold remains possible after bundling.